Lena's Python app already retries blocked Claude Fable 5 turns on Claude Opus 4.8 through the Anthropic SDK's refusal-fallback middleware. For one new endpoint she wants the API to do the retrying, and she plans to add the parameter to a call on her existing client.

That combination does not work as a design: the middleware and the server-side `fallbacks` parameter are mutually exclusive, so a client uses one or the other. An app that installs the middleware sends server-side requests from a separate client instance without it:

```python
from anthropic import Anthropic, BetaRefusalFallbackMiddleware

middleware_client = Anthropic(
    middleware=[BetaRefusalFallbackMiddleware([{"model": "claude-opus-4-8"}])],
)

plain_client = Anthropic()
response = plain_client.beta.messages.create(
    model="claude-fable-5",
    max_tokens=1024,
    messages=[{"role": "user", "content": "Hello, world"}],
    betas=["server-side-fallback-2026-06-01"],
    fallbacks=[{"model": "claude-opus-4-8"}],
)
```

Server-side fallback is a beta available on the native Claude API and Claude Platform on AWS, so Lena's new endpoint has to use one of those.